**Deployments accept a budget on create and update**

Deployments in Claude Managed Agents (beta) take the very same `budget` object that sessions take, and you can supply it either when creating the deployment or when updating it. The object has `type` set to `"limit"` and a `max_list_cost` made of an `amount` string and a `currency`:

```json
{
  "budget": {
    "type": "limit",
    "max_list_cost": { "amount": "2000", "currency": "USD" }
  }
}
```

The amount is counted in US cents, which makes `"2000"` equal to $20.